Several agents cooperate in Jorge's travel-planning session, and he suspects that one agent's note never reached another. He wants evidence from both the sending and the receiving side.

The beta List Events endpoint for Managed Agents on Amazon Bedrock returns two event types for agent-to-agent messages. An `agent.thread_message_sent` event is an observability event, emitted to the sender's output stream when the message is sent. An `agent.thread_message_received` event is a delivery event, written to the target thread's input stream when the message arrives.

Jorge can check the delivery side by filtering on the event type, then repeat the request with `agent.thread_message_sent` to see the sender's side:

```
GET /anthropic/v1/sessions/{session_id}/events?types[]=agent.thread_message_received
```

Results are ordered by `processed_at`, chronologically by default.